Yesterday a neuroscientist sent off one application. The chart of funders that Claude made for her in a Claude.ai chat still treats that grant as an open choice, and she wonders whether she has to describe her whole list again.

She only needs to say what changed. When a user tells Claude about an update, Claude redraws the grant options chart to reflect it. Her message can be this short:

```
I submitted the R03 yesterday. Redraw with that one marked as in-progress and re-rank what's left.
```

In the new chart the submitted grant moves to in-progress and the remaining dots, one per funder, re-rank. She can then see which application now leads among those she has not yet written.